Getting from a code change to a pull request in Claude Managed Agents (beta) takes three steps and two credentials. The agent starts by changing files in the mounted GitHub repo. It next pushes its branch with `git` in `bash`, and the Anthropic-side git proxy authenticates that push with the `authorization_token` of the `github_repository` resource. The last step relies on the session's vault, where the MCP credential is stored, to call the GitHub MCP server's `create_pull_request` tool.